# How to Handle Canvas Subscription Failures in a Windows Zoom Video SDK App

A canvas subscription asks the Zoom Video SDK to render a user's video into a window. The Windows rendering example in the Zoom plugin's Video SDK skill (`partner-built/zoom-plugin` in `anthropics/knowledge-work-plugins`) shows how to respond when such a subscription fails.

**Step 1: override the failure callback.** In your class derived from `IZoomVideoSDKDelegate`, implement `onVideoCanvasSubscribeFail`, which receives a reason, the affected user and a handle.

**Step 2: log the user and switch on the reason.** The example singles out three reasons:

```cpp
void onVideoCanvasSubscribeFail(ZoomVideoSDKSubscribeFailReason reason,
                                 IZoomVideoSDKUser* user, void* handle) override {
    std::wcout << L"Subscribe failed for: " << user->getUserName() 
               << L" reason: " << reason << std::endl;
    
    switch (reason) {
        case ZoomVideoSDKSubscribeFailReason_HasSubscribe1080POr720P:
            std::cout << "Already have a 1080p/720p subscription" << std::endl;
            break;
        case ZoomVideoSDKSubscribeFailReason_HasSubscribeExceededLimit:
            std::cout << "Subscription limit exceeded" << std::endl;
            break;
        case ZoomVideoSDKSubscribeFailReason_TooFrequentCall:
            std::cout << "Calling too frequently - add Sleep(200)" << std::endl;
            break;
    }
}
```

**Step 3: translate the logged number.** The example numbers the reasons from 0 to 6. Code 0 is None, 1 is HasSubscribe1080POr720P, 2 is HasSubscribeTwo720P, 3 is HasSubscribeExceededLimit, 4 is HasSubscribeTwoShare, 5 is HasSubscribeVideo1080POr720PAndOneShare, and 6 is TooFrequentCall.

**Step 4: check which cap you hit.** A log showing reason 1 tells you that an HD subscription at 1080p or 720p already exists. Reason 2 points to the ceiling of two 720p subscriptions, and reason 4 to the ceiling of two share subscriptions. The sample switch has no case for codes 2 and 4, so for those only the first log line, with the user name and the reason value, is printed.